# Design note: training path for a team starting on MCP and agents

**Context.** Our team already calls the Claude API and now plans to build an MCP server and an automated multi-step process. MCP stands for Model Context Protocol. We will use three consecutive modules near the end of the Claude Academy course "Building with the Claude API".

**Stage 1: Model Context Protocol.** Everyone takes this module, which begins with Introducing MCP, MCP clients and Project setup. Engineers who own the server concentrate on defining tools with MCP, the server inspector, defining resources and defining prompts. Engineers who own the client concentrate on implementing a client, accessing resources and prompts in the client. A quiz closes the module.

**Stage 2: Anthropic apps - Claude Code and computer use.** This module has four lessons. An opening lesson called Anthropic apps leads into Claude Code setup, Claude Code in action, and Enhancements with MCP servers. We schedule it second because the course does, and because its last lesson returns to MCP servers.

**Stage 3: Agents and workflows.** We have not chosen between a workflow and an agent, so the architecture review waits until this module is done. It teaches parallelization workflows, chaining workflows and routing workflows, then agents and tools, then environment inspection. The final lesson, Workflows vs agents, addresses our open question by name, and the Quiz on Agents and Workflows follows it.

**Decision.** Take the three modules in course order, and hold the review after the Stage 3 quiz.